**Q: If Claude Code blocks the install step in Claude Security's `install-cli` skill, does Claude try some other way to install the command?**

No, the skill's instructions leave no room for a workaround. The `install-cli` skill in the Claude Security plugin for Claude Code (repository anthropics/claude-plugins-official) exists to write the `claude-security` command to `~/.local/bin`. It tells Claude to run this as one Bash command:

```bash
python3 "${CLAUDE_PLUGIN_ROOT}/scripts/cli.py" --install
```

Claude is then told to show the command's output as printed and to do nothing else. If Claude Code does not allow the call, the skill instructs Claude to report two things: that the call was not allowed, and that nothing was installed.